PingOne's `email` attribute, labeled Email Address, is the recommended source of the email sent to Claude for both SCIM provisioning and SAML/OIDC sign-on. PingOne's `username` is the default login identifier but may differ from the person's email. In PingFederate backed by an LDAP directory, the equivalent choice is the LDAP `mail` attribute. Avoid `sAMAccountName` and `uid`, which may contain an employee ID or short username. The guidance applies to Claude Enterprise plans and Console organizations using SCIM, where the two emails must match exactly.